**A 400 error when an advisor meets async tools**

A Claude Messages API request can fail with a 400 error because of the model chosen for its advisor. The check is triggered by any of three things in the request: the wait tool, a running result (a `tool_result` with `status: "running"`), or a late result sent afterward for such a call. When one is present, fix the error by selecting a model with async tool support for the advisor tool's `model` field.